**Q: Two of my MCP tools have nearly the same pagination code. I figure it's fine to leave the copy until a third tool needs it. Does the mcp-builder skill agree?**

No, its threshold is two. The Python guide in Anthropic's mcp-builder skill (anthropics/skills repository) says "NEVER copy-paste similar code between tools" and "If you find yourself writing similar logic twice, extract it into a function." Two tools with near-identical pagination already meet that condition.

Pagination is also on the guide's list of common operations that should be shared, together with filtering, field selection and formatting. Separately, the guide says that authentication/authorization logic should be centralized. Under this guidance, the pagination code belongs in one function that both tools call.